# Annotated request: the lines that switch on a task budget

This call uses the Anthropic Python SDK against the Claude API to give Claude Opus 5.6 a task budget, meaning a token allowance for its full agentic loop.

```python
client = anthropic.Anthropic()

with client.beta.messages.stream(
    model="claude-opus-5-6",
    max_tokens=128000,
    output_config={"task_budget": {"type": "tokens", "total": 80000}},
    messages=[{"role": "user", "content": "Audit the test suite and list the gaps."}],
    betas=["task-budgets-2026-03-13"],
) as stream:
    response = stream.get_final_message()
```

**`client.beta.messages.stream`** reaches the Messages API, which is where task budgets are offered. Claude Managed Agents does not have them; an agent built there limits its spend with session budgets.

**`model`** must name one of the select models that the beta supports. The platform affects that choice. The Claude API, Claude Platform on AWS, Claude Models on Google Cloud (Anthropic managed or Google managed) and Microsoft Foundry (hosted on Anthropic or on Azure) all offer the beta through the Messages API, with supported models differing among them. Claude Opus 5.6, for instance, is not listed for Foundry hosted on Azure.

**`output_config`** holds `task_budget`. The 80,000 tokens here are a target for Claude Opus 5.6 to pace against, and the API will not cut it off when that figure is reached.

**`max_tokens`** is the hard ceiling, applied per request. It is independent of the budget, so neither value has to be below the other.

**`betas`** carries the required header value `task-budgets-2026-03-13`. A beta header grants early access to an experimental feature or new model capability that has not yet joined the standard API.